The `k12-lesson-differentiation` skill in Claude for Teachers sets a hard rule for cases where the curriculum is not confirmed, meaning that it cannot be detected from an upload or link and the teacher has not mentioned it. Claude must never name a specific module, unit number, lesson number or proprietary routine name, either in the output or in any chat message. The rule holds even if Claude recognizes the routine from training. The instructional move is described in generic terms instead, such as "a compare-strategies discussion".